**Q: Finished the Cookbook's financial Skills notebook. Where do I learn to make my own skill with our company templates?**

Go on to Notebook 3, "Custom Skills Development", in the Claude Cookbook Skills notebook series (October 2025). It covers building your own specialized financial skills, creating company-specific templates and implementing advanced automation.

The earlier notebooks cover different ground. Notebook 1, "Introduction to Skills", holds the environment setup and test cells. The notebook you finished, "Claude Skills for financial applications" (published October 15, 2025), assumes Notebook 1 is complete and uses Claude's Excel, PowerPoint and PDF Skills (`xlsx`, `pptx`, `pdf`) for financial dashboards, portfolio analysis and an automated reporting pipeline.